To keep a sales-coaching agent's memory tidy, a developer wrote a Python helper that maps each request type to an opt-in header string. She already uses the Claude Python SDK, and she dislikes maintaining the lookup table.

She can delete it. In Claude Managed Agents, dream calls, session calls and memory store calls use different beta headers (`dreaming-2026-04-21`, `managed-agents-2026-04-01` and `agent-memory-2026-07-22` respectively), and the SDK sets the right one on each call. A beta header opens a feature before it joins the standard API. A dream, in research preview, is a job that rebuilds a memory store from past transcripts. Neither call here needs header code:

```python
dream = client.beta.dreams.retrieve(dream.id)

session = client.beta.sessions.create(
    agent=agent_id,
    environment_id=environment_id,
    resources=[
        {"type": "memory_store", "memory_store_id": output_store_id},
    ],
)
```

Here `output_store_id` is the memory store that the completed dream produced.